With chunk summaries in hand and a merge prompt written, a developer on a film-production contracts app has one piece left: the request that produces the overall summary of a long location agreement and hands a string back to the app.

Anthropic's Python meta-summarization example (summarize chunks, then combine them) ends with this Claude API call:

```python
client = anthropic.Anthropic()
model = "claude-opus-5-6"
max_tokens = 16000

response = client.messages.create(
    model=model,
    max_tokens=max_tokens,
    system="You are a legal expert that summarizes notes on one document.",
    messages=[
        {"role": "user", "content": final_summary_prompt},
    ],
)

summary = next(block.text for block in response.content if block.type == "text")
```

The system prompt casts Claude as a legal expert summarizing notes on one document. `final_summary_prompt`, the text holding the joined chunk summaries and the instructions, is the only user message. The response's `content` is a list of blocks, and the `next(...)` expression picks the text of the first block whose `type` is `"text"`. In the example function, that value is what gets returned.